# Timeline of one session in the claude-quickstarts Modal demo

This sequence follows a managed-agent session through the Modal demo in the anthropics/claude-quickstarts repository, from webhook to exit.

1. **Delivery.** Anthropic sends the `session.status_run_started` webhook to `modal_sandbox_webhook.py`, the demo's Modal app.
2. **Verification.** The app checks the delivery with `client.beta.webhooks.unwrap()`.
3. **Draining.** It empties the self-hosted environment's work queue through `client.beta.environments.work.poller(drain=True, auto_stop=False)`.
4. **Sandbox start.** Each claimed session gets a Modal Sandbox, with a per-session `modal.Volume` mounted at `/workspace`.
5. **Credential handoff.** Only the work item's per-session `secret` goes into the Sandbox. The environment key remains in the webhook function, because the agent runs arbitrary bash and could read it otherwise. The sessions token in the secret is scoped to this one session, so even if it leaks it cannot claim work belonging to another.
6. **Preparation.** `sandbox_runner.py` calls `client.beta.environments.work.worker(...).handle_item()`, which builds the tool context for the session. It also attempts to download the agent's skills into `/workspace/skills/<name>/`. Under the demo's default setup that attempt fails, because the skills API accepts the environment key only.
7. **Tool execution.** A `SessionToolRunner` takes over the heartbeat, reconcile and event stream. It dispatches `bash`, `read`, `write`, `edit`, `glob` and `grep` calls and posts the results.
8. **Exit.** The runner force-stops the work item.
9. **Restart, if one occurs.** When the sandbox restarts for the same session, the volume at `/workspace` still holds the agent's working tree, along with any skills that were downloaded.